A travel-planning assistant chats lightly about destinations, then needs Claude Fable 5.2 to work harder when assembling a complex multi-city itinerary. The developer finds that the beta feature for switching levels inside a conversation isn't offered on the platform the app uses.

That feature is per-message effort (beta, `mid-conversation-output-config-2026-07-01` header), which changes levels while keeping the prompt cache. Where it isn't available, effort can still change between turns. The app sets a new top-level `effort` value on the next request, for example going from `medium` during the chat to `high` for the itinerary request.

The fallback has a cost: changing the top-level `effort` value can invalidate the cached messages. For this assistant, the developer should plan for that possible cache loss at the point where itinerary building starts, and at any later request that moves Claude Fable 5.2 back to `medium`.